Before removing a federated connection in Claude Tag, an admin has to know which bundle contains it, since deletion is done from inside that bundle. The bundle's name can be read from the connector, which is listed on the **Claude's connectors** tab. In the connector's **Access from** table, the name appears in the column headed **Set by**.